**I assumed `prepare_for_llm` in the Claude Cookbook summarization example counts tokens exactly. Does it?**

No, it only estimates. The Python function counts no tokens; it slices the string by characters on the assumption that a token averages 4 characters.

```python
def prepare_for_llm(text, max_tokens=180000):
    # Truncate text to fit within token limit (approximate)
    return text[: max_tokens * 4]
```

With the default `max_tokens=180000`, the first 720,000 characters are kept. Two consequences follow. The limit is approximate, since 4 characters per token is just an average. And whatever lies beyond the cutoff is dropped, so Claude never sees the end of a document longer than that, and the summary cannot cover it.